**Can Claude actually change employee records in Windmill, or is it limited to lookups?**

It can change them. Under the heading of people data, the Windmill HR connector for Claude lets you both query and update employees. It also manages groups and invites new members to your Windmill workspace. The matching tools in the connector's list include `employees_query` and `employees_update` for employees, `employees_groups_load` for groups, and `members_invite` for invitations. These actions stay within whatever your Windmill role and permissions allow.